**Reporting how many MCP completion options exist**

A Model Context Protocol (MCP) server may send only part of its completion options and still tell the client the full count. Under the 2026-07-28 schema, that count is allowed to exceed the length of the `values` array in the same `completion/complete` response, so a client should not assume the two match. Servers can also leave the count out. The field that carries it is `total`, inside the `completion` object of `CompleteResult`:

```ts
completion: { values: string[]; total?: number; hasMore?: boolean };
```